At install time, Claude Code treats a plugin's own `plugin.json` as the authority on its version. A marketplace entry that states a different `version` should therefore be updated to agree with the manifest. Marketplace owners can catch the mismatch on entries with a local-path `source` by running `claude plugin validate`, which reports it as a warning, not an error: `Entry declares version "<a>" but <path>/plugin.json says "<b>"`.